An in-house lawyer at a packaging supplier has just approved the wording of a letter chasing an unpaid invoice, and she wants to know where the Word file will land and what it will contain. She is using the `/demand-draft` skill in the litigation-legal plugin of Anthropic's claude-for-legal GitHub repository. The skill uses the `docx` skill to write its primary output here:

```
~/.claude/plugins/config/claude-for-legal/litigation-legal/demand-letters/[slug]/draft-v[N].docx
```

`[slug]` is the identifier passed to `/demand-draft`, which names the demand's folder, and `[N]` is the draft version. The file is formatted as a letter. It holds the letterhead or sender address block, the date, the recipient address block, the Re: line, the salutation, the body, the closing and the signature block. The signature block comes from the intake, the completed `intake.md` file from which the letter is drafted.